**Claude Code: triaging an error or stack trace**

Claude Code, Anthropic's coding agent, maps a runtime error, stack trace or log output back to the responsible code. The developer pastes the error into the prompt:

```
> getting this in production:
TypeError: Cannot read properties of undefined (reading 'sessionId')
    at validateSession (src/auth/session.ts:47)
    at middleware (src/auth/middleware.ts:12)
what's going on?
```

Claude Code reads the files named in the trace, explains what is undefined and why, and proposes a fix. When an error has no clean stack trace, the developer pastes whatever log output is available, and Claude Code reconstructs the failure from context.